**I named it `anthropic-cmek`, so why can't I refer to it that way?**

*The KMS wizard had me enter an alias, and I used `anthropic-cmek`. Naturally that's the identifier Claude Platform on AWS wants, right?*

It isn't. The alias is a label for the key in AWS KMS, but Anthropic rejects alias ARNs when you add a customer-managed encryption key (CMEK) on Claude Platform on AWS. Supply the ARN of the key itself. To get it, open the key under **Customer managed keys** in the KMS console and copy its ARN, or take `KeyMetadata.Arn` from the `aws kms create-key` output. Anthropic also rejects multi-Region keys, so the ARN must belong to a key created as a single-Region key.